Marta runs a small online language school where students pay monthly. Whenever she wants to know something about a student's account, she opens her billing system and clicks through several screens. She would rather type a question in ordinary words to an AI assistant and have it deal with the billing data for her.

The Claude marketplace lists a connector called Zoho Billing for this kind of need. According to its listing, the Zoho Billing MCP Server "lets AI assistants access and manage billing and subscription data using natural language." That covers both reading the data and managing it, with requests phrased in everyday sentences. The listing page, at claude.com/marketplace/plugins/zohobilling, has an "Add to Claude" link, which opens in a new tab and is where Marta would begin.